**Q: We've always approximated tokens from the length of the prompt and reply text. Close enough for ranking eval variants by cost on the Claude API, right?**

No. Estimates based on string length are off by enough to reverse a cost comparison, so the variant you rank as cheaper may be the more expensive one. The Claude API reports the real counts in each response's `usage` block. For every row of your eval results, record four numbers from that block: input tokens, output tokens, cache-read tokens and cache-write tokens. The last two cover prompt caching. Drop the length-based approximation and let the recorded counts feed your cost column.